**A colleague told me Anthropic ranked InfoTrack as Australia's top search platform. Is that where the "leading" claim comes from?**

The "leading" wording is found in the description on InfoTrack's listing in the Claude marketplace, which presents no ranking or comparison to go with it. The sentence reads: "Access Australia's leading legal, property, and compliance search platform through Claude." It is best read as the listing's own characterisation of InfoTrack. The practical content of the sentence is that the InfoTrack plugin connects Claude to InfoTrack's search platform, which covers legal, property and compliance searches in Australia, so a user reaches that platform through Claude.